**What Claude Desktop v1.37937.0 changed for everyday users**

Claude Desktop v1.37937.0, released on 2026-08-25, included several changes that people noticed without touching any configuration.

File attachments covered more formats. Legacy Word documents with the .doc extension began to open the way .docx files do. Excel spreadsheets, in both .xlsx and .xls form, had been refused until then; from this version they attached as text.

Sharing became narrower for one group. In organizations whose admin had turned Artifacts off, members lost the option to share chat artifacts. The removal applied to new sharing only, because links that had already been shared kept working.

Under its Cowork heading, the release added dictation in the Claude in Chrome side panel. Dictation depended on one setup step: the user had to allow the microphone once, in the extension's settings.

For people who run Code sessions on a remote host over SSH, the release fixed a connection failure that occurred when the configured identity file was a public key, an arrangement that is common with 1Password setups. Reconnecting to a host also gained the ability to ask for a password or a one-time code when one was needed.

A person who tried to attach a budget spreadsheet in an earlier version and saw it rejected would therefore have found, after updating to v1.37937.0, that the same .xls file attached as text.